Among the tools on the Claude marketplace listing for the athletedata plugin are three that start with `concept2_`, along with single tools named for sleep, activities, calendar events, watch workouts and subscription status:

```
concept2_get_result
concept2_get_results
concept2_get_strokes
eight_sleep_get_sleep
garmin_get_activities
apple_calendar_get_events
delete_workout_from_watch
athletedata_subscription_status
```

The singular `concept2_get_result` and the plural `concept2_get_results` are listed as separate tools.